**Q: We built an app that starts Claude Code sessions and registers its own in-process MCP server. Will our organization's allow and deny lists block it?**

They won't. An in-process MCP server with `type: "sdk"`, registered by the app that launched the session, bypasses Claude Code's MCP policy evaluation completely. Claude Code normally runs three checks before loading a server: it merges the lists from settings, tests the server against `deniedMcpServers`, and then tests it against `allowedMcpServers`. These SDK servers skip every one of them, so they need no allowlist entry, and a denylist entry doesn't stop them either.

This exemption doesn't describe the Claude desktop app's connectors, which have separate controls for how connectors reach Claude Code.